**Where's the Link setup in Claude Duet?**

It sits under Plugins. In Claude Duet, select the Plugins icon, then Payments, then Link. Link is Stripe's digital wallet, and connecting it is the first step before Claude Duet can pay for purchases you approve. The Claude changelog gave this path when it announced the beta feature on October 21, 2026. Note that Link in Claude Duet is offered on Pro, Max, and Ultra plans in the US and needs a US payment method. After the connection is made, each purchase still waits for you to approve its amount, either in the Link mobile app or at app.link.com.